Something odd appears in the logs of a weather-analysis service: the developer asked Claude's file storage for a file's content, passed the result to a function expecting bytes, and logged an object where data should be.

The cause is the return type. In the Claude API TypeScript SDK, the Files API method `client.files.download(fileId)` returns a response object, not the raw bytes. A second awaited step, `response.arrayBuffer()`, reads the file content from it.

```typescript
import Anthropic from "@anthropic-ai/sdk";

const client = new Anthropic();

const response = await client.files.download("file_011CNha8iCJcU1wXNR6q4V8w");
const content = Buffer.from(await response.arrayBuffer());
console.log(content.length);
```

Wrapping the result in `Buffer.from` gives the service a Node.js buffer to pass along. The call uses `client.files` without a beta header and requires `@anthropic-ai/sdk` 0.119.0 or later. The Files API is not available on Amazon Bedrock or Google Vertex AI.